"Prompting for frontend aesthetics" is a guide in the Claude Cookbook (platform.claude.com/cookbook), written by Prithvi Rajasekaran and dated October 2025. It explains how to prompt Claude for frontend designs that are distinctive and polished and that avoid generic aesthetics. The Cookbook places the recipe under two tags, Responses and Skills.